**`mcp_client.py`: MCP Client and Client Session**

The file `mcp_client.py` holds the client side of the example Model Context Protocol (MCP) project in the Claude Academy course on Claude with Google Cloud's Vertex AI. It has two main components. The MCP Client is a custom Python class that the developer writes to make the session easier to use. The Client Session is the actual connection to the MCP server, and it comes from the MCP Python SDK. Only the first of these is the project's own code.